Claude's Microsoft 365 connector accepts a personal Microsoft account, such as Outlook.com, Hotmail, Live, or MSN, on Free, Pro, Max, and Ultra plans. If you have a personal account, sign-in fails, and you weren't asked which account to connect, make sure you're using Claude on the web. Another possible explanation is that Microsoft 365 is already connected. Team and Enterprise plans don't support personal accounts.